# Code review: retry policy for Resumable Messages resuming requests

This Python helper decides what to do when a resuming request fails. A resuming request sends a resumption token to continue an unfinished turn under Resumable Messages, a Claude Platform beta (header `resumption-2026-10-08`).

```python
def next_step(status, body):
    if status == 429:
        return "resend_same_token"
    return "start_turn_over"
```

**Comment 1: too few failures are resent.** Any 5xx error also calls for the same request with the same token, including a 529 whose code is `resumption_token_check_unavailable`. A stream `error` event and a response that never arrives get the same treatment.

**Comment 2: 400s need their code read.** When the API can't resume, it returns an error and does not restart the turn. The 400 `invalid_request_error` carries a `resumption_` code in `error.details.error_code`, and some codes are fixed without discarding the turn. `resumption_request_changed` means a field, beta header, user profile or block differs from what the token allows, or `max_tokens` is too low. Key order can count as a difference. Correct the request and reuse the token. `resumption_token_invalid` means a malformed token or one Anthropic didn't issue, so send the token unchanged.

```python
def next_step(status, body):
    # status is None: no response, or a stream error event
    if status is None or status == 429 or status >= 500:
        return "resend_same_token"
    code = body["error"].get("details", {}).get("error_code")
    if status == 400 and code == "resumption_request_changed":
        return "correct_request_same_token"
    if status == 400 and code == "resumption_token_invalid":
        return "send_token_unchanged"
    return "handle_other_error"
```

**Comment 3: retries have costs.** The API bills each retry that it serves. Each one generates new output and can run server tools again. After a failed stream, the caller should remove that stream's new output from the display.